**My Google Cloud Storage bucket is created. Do all my Claude workspaces start using it automatically?**

No. With Enterprise Frontier Safeguards (EFS, in beta), customer-owned storage keeps a workspace's Sealed Safety Data in a bucket in your own cloud account, and connecting that bucket takes two stages. First the bucket has to be verified: it passes **Test setup** in the Claude Console, or you activate it through the Admin API. After that you opt in workspace by workspace. In the Console you select the bucket for each workspace that should use it, and in the Admin API you attach it to each one. A passing test or a successful activation alone doesn't connect any workspace to your Cloud Storage bucket.